# `FORCE_AUTOUPDATE_PLUGINS` in local Code sessions

`FORCE_AUTOUPDATE_PLUGINS` is a Claude Code variable that a user can set to keep automatic plugin updates running in local Code sessions of Claude Desktop on third-party (3P) when `disableNonessentialTelemetry` is `true`. That key, which turns off product analytics, also stops the requests that Claude Code makes for Anthropic's list of plugins. Unless the user sets the variable, plugins in local Code sessions no longer update automatically.